### A failed refresh after `list_changed`

`list_changed`, the notification a Model Context Protocol (MCP) server sends when its tools, prompts, or resources change, leads Claude Code to send that server a refresh request. The request can fail. When it does, Claude Code keeps the tools, prompts, and resources that it previously discovered for the server, and it holds on to them until a later refresh succeeds.